Claude Design, Anthropic's beta tool for visual work, needs to be told what a design should look like, in the view of Anthropic product designer Nate Parrott. Writing on July 24, 2026, he says that when left undirected, Claude picks one of its favorite aesthetics, adding, "You'd probably recognize them." He offers three ways to head that off: specify fonts and colors, provide a moodboard of images for inspiration, or ask Claude to brainstorm font-and-color pairings and go back and forth until a pairing feels right.